A data analyst in Sydney is charting traffic on her company's model gateway. She finds one session identifier recurring across unrelated conversations on the same PC, then changing partway through the local working day. It looks to her like a bug.

This pattern matches the helper requests of Claude for M365, the requests the add-in sends to the model endpoint for jobs such as summarizing a long conversation or writing the status line shown while Claude thinks. Each carries a session ID made from three things: the kind of helper request, the device identifier, and the date in UTC. Helper requests of one kind, from one device, on one day therefore share a session ID, and the day is the UTC day rather than her local one. She should count conversations from chat messages instead, where the session ID is the conversation's ID.